An account manager left a design agency last week. Before going, she had emailed five client contacts invitations to a Claude artifact. Three can still open it, while two who never got around to accepting now find that their invitations fail.

This is how email invitations to Claude artifacts (in beta) behave. When the person who sent an invitation leaves the organization or loses edit access to the artifact, their pending invitations stop working. People who already accepted keep access until someone removes them.

For the two who are stuck, someone else needs to invite them. On the agency's Team plan, the artifact's owner or anyone who can edit it can send invitations from the "Share" menu. The three who accepted appear there under Invited from outside your organization, where their access can be changed or removed.